**Briefing: Medgate's Claude Code pilot**

**The company.** Medgate is one of Europe's largest telemedicine providers, meaning that it puts patients in touch with doctors remotely. It serves 2.5 million patients across Switzerland and Germany through mobile apps, phone consultations and integrations with healthcare systems. During peak winter periods it handles approximately 3,000 consultations a day.

**The project.** Medgate deployed Claude Code, Anthropic's AI coding product, in a pilot that ran for three months and involved four teams and approximately 15 engineers. Its partner was OWT, a consulting firm and Swisscom company with more than 200 experts across Switzerland. Anthropic's customer case study calls OWT Switzerland's leading technology consultancy.

**The reported results.** Anthropic's case study lists four headline outcomes from the pilot phase:

- Test case development was up to 80% faster.
- Delivery time fell by 50-99% for some development features.
- Bug resolution was 90% faster through automated root cause analysis.
- Code quality improved by 50% with AI-enhanced reviews of pull requests (PRs), the proposed code changes that are checked before merging.

Two of these figures carry qualifiers: the test case figure is an upper bound ("up to"), and the delivery time range covers only some features.

**The decision.** Once the pilot had ended, Medgate decided to roll out both Claude Code and OWT's methodology across its entire engineering organization. Paul de La Rochefoucauld, Medgate's CTO, said: "We're developing at startup speed with enterprise reliability."